Token Security and Venice are two identity-focused integrations with the Claude Compliance API, the API that security platforms use to monitor Claude activity. Token Security discovers, governs, and secures the non-human identities (NHI) behind Claude usage, surfacing stale keys, ownership gaps, and agent activity within a unified NHI security platform. Venice discovers Claude Enterprise users and correlates AI agents with their owners' identities. It scores each one's blast radius and flags standing privilege so security teams can move it to just-in-time access.